**I assumed Managed Agents take the same thinking settings as the Messages API. Where do I switch on thinking titles for my agent?**

You can't switch them on there. Thinking titles, the beta status lines that stream while Claude thinks, are available only on the Claude Messages API. On that API they are controlled by `thinking.display`, which you set to `"titles"` on a streamed request carrying the `thinking-display-titles-2026-12-01` beta. A Managed Agents agent has no `thinking` field at all, which means it has no display setting to put that value in.

To follow what an agent is doing in Managed Agents, use session events. They are the way to track an agent's progress in that product.